Priya runs platform operations at a logistics company and keeps her team's Anthropic organization in Terraform. Her finance partner asks two things: how much each member is allowed to spend, and how much each has spent so far.

The Anthropic Terraform provider has a data source for this, `anthropic_effective_spend_limits`. It reports members' effective spend limits together with their spend, and it returns the results as rows in a read-only list called `items`. The provider is in public beta, so breaking changes may later require updates to her configuration. Its only official source address is `anthropics/anthropic`.

```hcl
terraform {
  required_providers {
    anthropic = {
      source = "anthropics/anthropic"
    }
  }
}

data "anthropic_effective_spend_limits" "all" {}
```

After `terraform init` installs the provider, Priya reads the rows from `data.anthropic_effective_spend_limits.all.items`.